Advising against going further is allowed at any sign-off gate of a migration run with Anthropic's Claude Code Migration Kit: both "stop here" and "Don't migrate" count as valid recommendations. Progress updates take the form of numbers, not prose, with `queue_runner.mjs status` supplying the burndown figures (the script lives at `scripts/queue_runner.mjs`). Both instructions are listed as constant behaviors in the kit's `code-migration` skill.